A ski resort's admin backend sends plain HTTP requests with no client library. It needs to read the backlog of the agent that compiles trail reports, and to halt a single job when staff ask.

The agent uses a Claude Managed Agents self-hosted environment, meaning its tools run on the resort's own worker, which pulls work items from Anthropic's queue. Two REST endpoints cover the need:

```
GET  /v1/environments/{id}/work/stats
POST /v1/environments/{id}/work/{work_id}/stop
```

The `GET` reads the environment's work-queue statistics, and the `POST` stops the work item named by `work_id`. Each request needs `x-api-key` and the `managed-agents-2026-04-01` beta header; the worker's environment key is the wrong credential here. The requests should originate outside the worker host, since an organization-scoped API key on that host would be exposed to agent tool calls.